**Variable set, but the session uses ordinary tools**

You can set `CLAUDE_CODE_EXPERIMENTAL_CODE_MODE` to `1` and still land in a Claude Code session where Code Mode, the experimental feature that runs tool calls from JavaScript, isn't active yet. A restart fixes one such case: quit, relaunch Claude Code by the same method with the variable still at `1`, and confirm that the `is on` line now appears. You can recognize this case by the notice that Claude Code prints:

```text
Code Mode (experimental) will be on after you quit and start Claude Code again the same way. This session uses the ordinary tools.
```